When a blend in Google Data Studio shows duplicate totals or has rows missing, the diagnosis involves matching four things across the joined data sources: grain, keys, join type and filters. The Claude marketplace plugin Data Studio Skills - Automations.app includes a skill for this work, listed under the name `data-studio-blend-and-join`.